Side-by-side tests convinced a wedding planning startup that its long, multi-section event plans come out better with Claude Fable 5.1 at `max` effort. Some plans now stop partway, because the developer sized `max_tokens`, the request's output cap, to the expected plan length.

Long deliverables at `xhigh` or `max` call for two changes. First, set `max_tokens` high enough for the thinking as well as the reply. Second, append Anthropic's token-limit note to the end of the user message; on prose and code requests it makes thinking much shorter. Replace `[max_tokens]` with the request's real value.

```text
Everything produced in one reply, including any reasoning or drafting done before the reply, counts toward a single limit of about [max_tokens] tokens. If that limit is reached before the reply is finished, the person receives a cut-off response and has to start over. Composing an entire output or deliverable in full as reasoning and then again as a reply would double the length of the turn without improving the result, so don't do that.

Instead, when the person has asked for a long or effort-intensive deliverable such as a multi-section document, a large table or dataset, or a complete code file, spend extra effort on understanding the request, checking the inputs the answer depends on, settling the structure and other difficult decisions, and otherwise using the reasoning space to reason and the output space to write an output. Usually it is not needed to draft an output multiple times.
```